Every week, an operations lead at a pet supplies brand downloads spreadsheets from one dashboard, opens another to check advertising, and then pastes figures into Claude to ask about them. She wonders whether the exporting and tab switching can be dropped.

According to its Claude marketplace listing, the Helium 10 plugin is meant for this. The listing says it makes Helium 10 "a native part of your Claude workflows without switching between dashboards or exporting a single file." The data is accessed directly in Claude, so no download step comes first. The listing also says whom the plugin serves: it is "Built for active brands with real account data across Research, Ads, and Commerce." Her brand fits if it has that account data and an active Helium 10 Diamond plan, since lower-tier accounts are not supported.